**Briefing: the Vm Disk Cleanup plugin**

Vm Disk Cleanup is a plugin listed on the Claude marketplace at claude.com/marketplace/plugins/vm-disk-cleanup. It addresses disk-full errors, the failures that occur when a machine has no storage space left to write to.

*Purpose.* The listing gives the plugin two jobs: to prevent disk-full errors and to recover from them. The first job applies before the disk fills, and the second applies after an error has already occurred.

*Where it applies.* Two settings are named in the listing. One is Cowork session VMs, where VM stands for virtual machine. The other is Claude Code environments.

*What it removes.* According to the listing, the plugin clears four kinds of material:

- caches, which hold stored copies of data kept for reuse
- temp files, meaning temporary files
- build artifacts, the output left behind when software is built
- node_modules, the folders that hold a Node.js project's installed packages

The listing describes this work as a "phased cleanup", that is, a cleanup carried out in stages.

*What it contains.* Under the heading "What's included", the listing shows a single component, a skill named vm-cleanup. The plugin's name and the skill's name therefore differ: the marketplace entry is called Vm Disk Cleanup, while the skill inside it is called vm-cleanup.